**Q: What does the supplier-escape-to-alternate-source skill in Claude for Manufacturing actually do?**

It takes a defect that came in with bought material and carries it through to a request for quote (RFQ) from another supplier. The skill belongs to Anthropic's Claude for Manufacturing plugin, published in the GitHub repository anthropics/claude-plugins-official, where it is Chain 5. It starts from a nonconformance traced to purchased material and links three other skills in a fixed order:

```
ncr-writeup → root-cause-capa → supplier-quote-request
```

The first writes the nonconformance record (NCR) and its containment, the second establishes root cause and records the corrective action, and the third builds the alternate-source RFQ. The chain is called cross-area because it begins in quality and finishes in sourcing.